**Why some Bash events in Claude Code lack `description` and `dangerouslyDisableSandbox`**

Two different tools report `Bash` as their `tool_name` in Claude Code's OpenTelemetry data, and they don't log the same details. The desktop app's workspace Bash tool records only `bash_command`, `full_command` and `timeout`. Claude Code's Bash tool records those three plus `description` and `dangerouslyDisableSandbox`. In both cases the values come from the `tool_parameters` JSON string on the `claude_code.tool_result` event, which requires:

```bash
export OTEL_LOG_TOOL_DETAILS=1
```